When a company wants its people to use both Claude Code and Claude on the web, and wants billing and team management handled centrally, the fit is Claude for Teams or Claude for Enterprise. Among the ways to set up Claude Code for an organization, these two plans give the best experience and are recommended for most teams.